Some tasks have no connector for Claude to use; an internal dashboard and a legacy portal are the two examples that Anthropic names. For work of this kind, Anthropic points to a form of computer use in which Claude handles Mac apps in the background. Announced in beta on September 2, 2026, it is called Background mode.